When a new Claude Code conversation in VS Code ignores the `permissions.defaultMode` you wrote in `~/.claude/settings.json`, something higher in the extension's lookup order may have won. That key, whether from your user file or managed settings, ranks third. Above it is your last choice in the mode indicator, provided it was Manual, Accept edits, or Auto; Plan and Bypass permissions last for one conversation and aren't carried over. At the top is `claudeCode.initialPermissionMode`. The built-in default for your plan, provider, and organization settings comes last. With `claudeCode.claudeProcessWrapper` set, only the top two count.